A two-person team runs a Model Context Protocol (MCP) server for a museum's collection catalog. They want richer descriptions of what their tools accept and return, but they worry that a change to the protocol's schema rules will strand the tools they have already shipped.

MCP proposal SEP-2106 (created 2026-01-06, status Final) addresses their goal. It loosens the restrictions on three fields: `inputSchema`, which describes a tool's arguments; `outputSchema`, which describes its results; and `structuredContent`, which carries the JSON value a tool returns. The stated aim is to let MCP servers use the expressiveness of JSON Schema 2020-12 while maintaining backward compatibility with existing implementations.

The team can therefore plan richer schemas across all three fields. Because SEP-2106 is a historical record of the accepted design, they should confirm the details in the current MCP specification and its changelog.